For work with metrics, five tools are named in the Claude marketplace listing of an AI analyst plugin. One begins with "list" (`list_metrics`), three begin with "get" (`get_metric`, `get_metric_results` and `get_metric_insights`), and one begins with "execute" (`execute_metric`). The plugin that supplies these metric tools to Claude is Orion by Gravity.